**`BetaDeletedRBACGroupMember`**

`BetaDeletedRBACGroupMember` is the object returned by the Claude API's beta Remove RBAC Group Member endpoint, which removes a User from an RBAC Group. A 200 response carries `rbac_group_id`, `user_id` and a `type` of `rbac_group_member_deleted`:

```json
{
  "rbac_group_id": "rbac_group_012rppKaSVsmTo6NqRDXQXNF",
  "type": "rbac_group_member_deleted",
  "user_id": "user_01WxYzAbCdEfGhJkMnPqRsTu"
}
```

The endpoint, `DELETE /v1/organizations/rbac_groups/{rbac_group_id}/members/{user_id}`, serves Claude Enterprise organizations only. It cannot modify groups provisioned by an identity provider (source type `"scim"`).